**"Claude ran out of context on this turn"**

"Claude ran out of context on this turn" appears in a Claude Code project when a single thread, the session working on one task, outgrows its context, even though threads compact automatically. The project conversation has its own limit on what it uses: Claude works there from recent messages, recent threads, and the project's memory rather than the entire history. A detail that Claude should keep knowing therefore belongs in project memory. Projects is a public beta feature on Pro, Max, Ultra, Team, and Enterprise plans.